Research files can stay on a lab's own machine while an agent analyzes them, because Claude Science, Anthropic's application for macOS and Linux, runs locally as a daemon with a browser interface and reads files in place. The host may be a laptop, a lab Linux box, an HPC login node, or a cloud VM in the organization's tenancy. Some data does leave: whatever content the agent reads as part of an analysis goes to Anthropic's API as context, under the data-use and retention commitments of the user's plan. Every other kind of outbound traffic is governed by an OS-level sandbox that denies network egress by default.